**Four terms behind dynamic workflow capacity on self-hosted Claude Managed Agents**

**Workflow run.** Dynamic workflows are a beta feature of Claude Managed Agents in which an agent handles a large task by writing a script that starts many agents and combines what they return. On a self-hosted deployment, your server executes that script in the background, and the execution is called a workflow run. A client application isn't cut off from this background work: it can follow the run's states and events.

**Workflow agent.** This is an agent that a run's script starts. It runs as a thread of the same session. Workflow agents are counted apart from the rest of a server's turns, so they don't use up the room that other turns have.

**`scheduler.max_concurrent_turns`.** Left at its default, this setting gives each server room for 128 turns that aren't workflow agents and, on top of those, up to 128 workflow agents at the same time. Added together, one server can have as many as 256 things in progress at once. Both 128s and the 256 describe the default value only, and all three are per-server figures.

**Sizing recommendation.** The recommended size is 4 vCPUs and 8 GiB of memory for each server, with another 1 GiB when the Files API is in use. It comes with a condition. It's meant for deployments whose runs often get close to 128 workflow agents working simultaneously, which is the most one server runs under the default setting. The number to compare with your workload is therefore the 128 for workflow agents, not the combined 256.